The wait tool and `status: "running"` tool results, the two request elements behind async tools on the Claude Messages API, fall outside HIPAA eligibility. Async tools let an application answer a slow custom tool call at once and deliver the outcome in a later message while Claude carries on. A request to `/v1/messages` that includes either element is classed as not eligible for HIPAA, so a developer who needs that eligibility can't rely on the feature. Zero data retention is a separate status, under which async tools are eligible, with restrictions for Covered Models and not on a message thread.